"What are homes selling for per square foot, and how many are on the market?" A local news reporter working on a housing story has that question about a U.S. city, and she also wants to know something about who lives there.

The Fragua Data USA plugin in the Claude marketplace includes a skill for this kind of request, called `fragua-data-usa`. The skill answers questions about U.S. real estate markets and demographics, and it does so with the Fragua Data USA connector, the plugin's link to data from Fragua by Atlas Real Estate Analytics.

The skill's description says to use it when the user asks about topics such as home prices, price per square foot, supply, listings or comparables. Her opening question touches two of those topics, price per square foot and supply. Her interest in the residents falls under demographics.